`read_network` and `read_console` have a starting point that limits what they can show. In the browser use tool (`browser_toolset_20260801`) on the Claude API, these optional members return a tab's requests and console entries, but entries exist only from the moment your browser automation attached to the tab. For a tab that was open before then, earlier activity is absent, so an empty result is no evidence that the tab was quiet.